`cobrowse-sdk-api.md` is a reference file in the rest-api skill of the partner-built Zoom plugin for Claude, kept in Anthropic's knowledge-work-plugins GitHub repository at `partner-built/zoom-plugin/skills/rest-api/references/cobrowse-sdk-api.md`. It describes itself as the "authoritative endpoint inventory for Cobrowse SDK." The file mirrors the official Zoom API Hub OpenAPI document for that product area, and the HTTP methods and paths it lists are generated from that document's `paths` object.